**A colleague told me .md and .csv files can only be pasted inline because the Claude Files API has no type for them. True?**

Pasting is one of two options. Since .csv and .md files are already plain text, you can read them and include their content directly as text in a message, or you can upload them through the Files API with an explicit `text/plain` content type. In the Python SDK, the content type is the third item of the `file` tuple:

```python
import anthropic

client = anthropic.Anthropic()
uploaded = client.files.upload(
    file=("changelog.md", open("changelog.md", "rb"), "text/plain"),
)
```

You then reference `uploaded.id` as the `file_id` in a `document` content block. Both routes have Claude read the file as text. For analyzing a CSV as a dataset, use the code execution tool with a `container_upload` block.